If hooks, a custom status line and a custom `@` file suggestion command have all stopped working together in Claude Code, one key that produces exactly that result is `disableAllHooks`. Anyone using it to switch hooks off should expect to lose the other two customizations as well. Since user, project, local and managed settings all accept the key, any of those four places may be where it was set.